A theoretical chemist has a screening project that will run for months, and the usage that comes with his lab's seats won't cover it. He asks whether there is any funding route for more capacity.

AI for Science is Anthropic's grant program for ambitious research projects that need more credits than a seat provides. Groups on the Claude Team plan for scientists, Anthropic's discounted plan for academic and nonprofit research groups, can apply through it for extra usage or API credits to support months of sustained work.

The credits do not come automatically with the plan. The program is application-based and reviewed on merit, so the chemist has to apply and his project has to be judged worth backing. Anthropic says it has backed hundreds of projects so far across institutions and scientific domains.